Fast mode on Claude Platform is eligible for zero data retention (ZDR), with restrictions applying to Covered Models. A fast mode request goes to the same Messages API endpoint as a standard one and simply uses faster inference. As a result, ZDR applies regardless of the speed setting, whether the request sets `speed: "fast"` or runs at standard speed.